A chemistry tutor fixed a typo in a flashcard artifact that is on her Claude profile, yet students still see the mistake. She also edited a slide deck, and it vanished from the profile altogether.

Both results are expected with Claude profiles, which are in beta on Ultra plans. Changes to an added artifact don't show until she opens Share and clicks "Update to latest version." The update goes through the same safety and policy check as the original, and people keep seeing the earlier version until it passes.

Artifacts made from a template, like decks and designs, behave differently. They come off the profile when changed and stay off until she updates them and the update passes. On Pro, Max, or Free plans, she couldn't update artifacts on her profile.